The Anthropic Software Directory Terms set a privacy condition for Software, such as an MCP server, Skill folder, plugin, or app, submitted to an Anthropic directory. It applies if the submitter or the Software collects or shares user information or other personal data. In that case the submitter must provide and adhere to a privacy policy for the Software and provide all applicable third-party privacy policies. Every such policy must clearly and accurately describe to users what user information the submitter and third parties collect, and how they use and share it.